A lab head has set aside an afternoon at the group retreat for planning around things that could go wrong. She needs an order of business so that the discussion does not become a list of complaints.

The Adversity Response Planning skill in Anthropic's Bio-Research plugin lays out a workflow in four phases:

1. **Anticipate Failure Modes:** list likely adversity scenarios and rate them.
2. **Upgrade Opportunities:** for high-likelihood or high-impact failures, ask how a fix could improve the project and what skill it would develop.
3. **The Ensemble View:** treat the project as a family of possible paths that share a core theme.
4. **Historical Examples:** consider two cases, PROTAC discovery and a steroid receptor study, in which a crisis produced a better result.

The workflow's output is a three-page Adversity Playbook.